Anthropic's Compliance API Activity Feed shows changes made to your customer-managed encryption keys (CMEK) configuration. CMEK is the feature in which your own key wraps the data keys that encrypt stored data. Key operations, meaning the operations Anthropic performs using your key, are absent from this feed. Those can be recorded by your cloud's audit log instead.